**A VM is always the safest sandbox, right?**

*I assumed that putting Claude Code in a full virtual machine beats gVisor or anything else by definition.*

A VM gives a strong boundary, but it isn't automatically more secure than alternatives like gVisor, which intercepts a container's system calls in userspace.

Running Claude Code or an Agent SDK application in a virtual machine provides hardware-level isolation through CPU virtualization extensions. Every VM has its own kernel, so a vulnerability in the guest kernel doesn't directly compromise the host.

The catch is that a VM's security depends heavily on the hypervisor and on the device emulation code. Both VMs and gVisor are rated excellent for isolation strength, and in both cases only with correct setup.